**Q: I assumed Client ID Metadata Documents proved who an MCP client is. If a desktop client only redirects to localhost, can our authorization server treat it like any other client?**

Not quite. The Model Context Protocol (MCP) authorization specification (2026-07-28) states that Client ID Metadata Documents, by themselves, cannot stop impersonation of `localhost` URLs. So the authorization server has extra work to do. When a client's redirect URIs are `localhost`-only, the server SHOULD show the user additional warnings. If you want stronger assurance, the server MAY require additional attestation mechanisms, which is optional. One related step is mandatory: the authorization server MUST clearly display the redirect URI hostname during authorization.